Site reliability engineer Owen hesitates before accepting the settings Claude Code has drafted for auto mode. The draft from `/auto-mode-setup` proposes new classifier rules, and he worries that saving them will wipe out the protections that ship with the product.

Claude Code handles this on save. It includes the literal string `"$defaults"`, which keeps the built-in rules, in each of the `allow`, `soft_deny`, and `hard_deny` lists that the draft adds entries to. Those lists hold exceptions to soft blocks, destructive actions that user intent can clear, and actions blocked even on request. Built-in rules Owen hasn't replaced stay in effect.

One exception applies: if he already wrote an `allow` list without `"$defaults"`, Claude Code doesn't insert it there. He can review `~/.claude/settings.json` or run `claude auto-mode config` after saving. His Team plan needs v2.1.228 or later (v2.1.233 on native Windows).